Setting a manual thinking budget through `budget_tokens` is not an option on two Opus 4 models, and neither is tuning sampling parameters; both were removed, leaving adaptive thinking as the single supported kind. The two models are Claude Opus 4.8 and Claude Opus 4.7 on the Claude API. The older of the pair, Claude Opus 4.7, offers 1M tokens of context, works with a high degree of autonomy, and does well on vision, memory, knowledge work and long-horizon agentic tasks.